# Reviewing and inspecting code with Claude Code 2.1.334

Three changes in Claude Code 2.1.334 concern which instructions a review follows, which files a search can show and how a developer looks over Claude's edits.

The first is folder-level REVIEW.md support in the `/code-review` command. From this version, local reviews also follow REVIEW.md files found in the folders above a committed change. If a committed change sits inside a subfolder, a REVIEW.md placed in a folder above it is followed in a local review of that change.

The second concerns Grep, the search tool. In some sessions it now applies fewer ignore files. The practical result is that Grep can show files that those ignore files used to hide. Since the change applies only to some sessions, a file that newly appears in results in one session will not necessarily appear in every session.

The third belongs to the VS Code extension. The chat header gained a count of changed lines, and a new "Review Session Changes" command was added. Both open the files that Claude edited during a session together in one diff tab. An edit can also be inspected at the point of approval: edit and write permission cards carry an "Open diff" link in chats opened from the session list. That link is not present in the extension's new look.